**How `document-api.md` invokes a skill**

`document-api.md`, an example slash command in the command-development skill of the plugin-dev plugin (anthropics/claude-plugins-official), invokes a plugin skill by writing the skill's name in its prompt text. The named skill is api-documentation-standards, and five requirements follow the sentence that names it: OpenAPI 3.0 compliance, consistent formatting, complete coverage, example quality and error documentation.

```markdown
Use the api-documentation-standards skill to ensure:
- **OpenAPI compliance** - Follow OpenAPI 3.0 specification
- **Consistent formatting** - Use plugin's documentation style
- **Complete coverage** - Document all endpoints and schemas
- **Example quality** - Provide realistic usage examples
- **Error documentation** - Cover all error scenarios
```